A freelance contractor has agreed to build a Zoom chat assistant for a marketing agency and wants to know which pieces of guidance are essential and which can wait until later.

The Zoom plugin in Anthropic's knowledge-work-plugins repository answers this in its AI-powered Team Chat bot use case, which lists four skills:

- **zoom-team-chat** is the primary skill and covers chatbot functionality.
- **zoom-rest-api** handles meeting creation and user management.
- **oauth** covers user authentication flows and is optional.
- **zoom-meeting-sdk** covers advanced meeting integrations and is optional.

For a first version that chats and schedules meetings, the contractor works from zoom-team-chat and zoom-rest-api. She can add oauth when she takes on user authentication flows and zoom-meeting-sdk if the agency asks for advanced meeting integrations.